A language-tutoring startup prepared an Amazon S3 bucket for its Claude workspace, and every check passed last week. Since then, an infrastructure cleanup pointed the bucket's default encryption at a different key. Today the developer tries to connect the bucket to its first workspace and is refused, which puzzles him because activation had succeeded.

This is expected behavior for customer-owned storage in Enterprise Frontier Safeguards, a beta on Claude Platform. Anthropic checks the bucket again when it is attached. If the default encryption key of an Amazon S3 bucket changed after activation and no workspace uses the bucket yet, Anthropic refuses the Admin API attach request.

What he does next depends on how the setup was built. IAM roles created with his own tooling can move to another key through a procedure that ends in registering and activating again. Anthropic's CloudFormation template and Terraform file support only one key.